Every Monday, Hannah, who manages operations for a data analytics group, is asked how the line of waiting jobs looks in the environment her team hosts. She wants summary numbers about the queue itself, without paging through individual items. The Claude API has an endpoint for this among the Work endpoints of its beta Environments reference. It is called Get Queue Statistics, and it returns statistics about the work queue for an environment:

```
GET /v1/environments/{environment_id}/work/stats
```

Hannah puts her environment's identifier in place of `environment_id`. The path has no `work_id`, since the request concerns the environment's queue. For the items themselves, the separate List Work Items endpoint is `GET /v1/environments/{environment_id}/work`.